Amara is sorting through a folder of saved JSON payloads left by a former teammate at her Claude Enterprise organization. The files are unlabeled, and she wants to spot the ones that describe staff groups.

Two fields help her recognize output from the Claude API's Get RBAC Group endpoint, which retrieves an RBAC Group by ID for Claude Enterprise organizations only. In the endpoint's example response, `type` is the string `"rbac_group"`, and `id` begins with the prefix `rbac_group_`:

```json
{
  "id": "rbac_group_012rppKaSVsmTo6NqRDXQXNF",
  "type": "rbac_group"
}
```

This excerpt shows just those two fields of the `RBACGroup` object. When Amara finds a file shaped like it, she can take the `id` value and place it in `GET /v1/organizations/rbac_groups/{rbac_group_id}` to retrieve that group again.